After a startup's engineer moves her Model Context Protocol (MCP) server to a new address, clients connect, receive a 401, download a small JSON file from the server, and then give up before any login window appears. The file still carries the old address.

That file is the Protected Resource Metadata document used in MCP authorization over HTTP. Its `resource` field identifies the MCP server, and RFC 9728 Section 3.3 says clients must not use a document whose `resource` doesn't match. A client that refuses the stale document is behaving correctly.

The fix is to set `resource` to the exact URL that clients connect to. For a server reached at `https://your-server.com/mcp`:

```json
{
  "resource": "https://your-server.com/mcp",
  "authorization_servers": ["https://auth.your-server.com"],
  "scopes_supported": ["mcp:tools"]
}
```